The initiating-coverage skill in Anthropic's financial-services repository includes a verification checklist between Task 2 (Financial Modeling) and Task 3 (Valuation Analysis). It confirms that historical financials were extracted or provided, that the Excel file was created and can be opened, and that the model has all six essential tabs: Revenue Model, Income Statement, Cash Flow, Balance Sheet, Scenarios and DCF Inputs. It also checks that 3-5 years of historical data are incorporated, that projections run 5 years forward, and that the Bull/Base/Bear scenarios are complete.